`tool_choice: {type: "any"}` and `tool_choice: {type: "tool", name: ...}` force tool use, and several models reject them: Claude Fable 5.2, Claude Mythos 5.2, Claude Fable 5.1, Claude Mythos 5.1, Claude Opus 5.6, Claude Opus 5.5, Claude Sonnet 5.6 and Claude Sonnet 5.5. The Claude API returns 400 `tool_choice: type "tool" and "any" are not supported for this model.`, also on `count_tokens` and Batches. Use `auto` plus a prompt instruction, with `strict: true` for schema-valid arguments, or use structured outputs.

```json
{"model": "claude-opus-5-6", "tool_choice": {"type": "auto"}}
```